If an agent's shell command runs as root on your host's container, Anthropic has no mechanism there to confine it. Nor does Anthropic check whether the image was built from trustworthy packages. Both limits apply to self-hosted sandboxes in Claude Managed Agents, where the agent loop stays on Anthropic's orchestration layer while tools execute on infrastructure you control. Deciding what goes into the image, locking the container down and limiting the tool process to minimal permissions are therefore tasks for whoever operates the `self_hosted` environment.